# Head to Head: Claude Fable Models Against Claude Opus 5.5, Each Working Alone

How far ahead a Claude Fable model looks depends on which Claude Opus 5.5 effort level serves as the baseline. The figures below come from Anthropic's internal defect-search benchmark on Claude Managed Agents, where a single model searched code part by part, ten runs per configuration. Scores are mean F1, and a point is 0.01. Claude Fable 5.2 was tested before its release.

The baseline itself varies with effort. Claude Opus 5.5 scored 0.850 at `high` ($236 USD per run), 0.827 at `medium` ($200) and 0.489 at `low` ($38).

| Claude Fable 5.2 effort | Mean F1, cost | Lead over Opus 5.5 `medium` | Cost multiple |
| --- | --- | --- | --- |
| `low` | 0.866, $357 | 3.9 points | 1.8 times |
| `medium` | 0.877, $378 | 5.0 points | 1.9 times |
| `high` | 0.909, $563 | 8.2 points | 2.8 times |

Switching the baseline to Claude Opus 5.5 at `high` narrows the margins. Claude Fable 5.2 at `medium` then leads by 2.7 points for 1.6 times the cost.

Claude Fable 5.1 made a weaker case. At `high` it cost $716 per run and finished 2.0 points above Claude Opus 5.5 at `medium`, which cost $200. Its score was also fairly flat across effort levels: `low` came in 1.8 points under `high`, whereas Claude Opus 5.5 lost far more between those two settings.

A team now running Claude Opus 5.5 at `medium` can read the table as three priced steps. The move from Claude Fable 5.2 `low` to `medium` added $21 per run, and the move from `medium` to `high` added $185.